**We run on Claude Platform on AWS. The Admin API flow for customer-managed keys accepts `"type": "aws"`, so that's the path for us, right?**

No. The `"aws"` type describes where the key is held (AWS KMS), not which Claude offering you use. The three Admin API calls that create, validate, and attach a customer-managed encryption key (CMEK) are the procedure for Claude Platform.

Claude Platform on AWS has its own CMEK setup steps, and you should follow those. The same is true for Claude Enterprise and for Claude Models on Google Cloud (Anthropic managed): each uses the setup steps for that platform. An organization on Claude Platform itself is the one that uses the Admin API flow, with a key in AWS KMS, Google Cloud KMS, or Azure Key Vault.